"How do I call the reviewer from my script, and what do I do when it rejects something?" A build engineer at a logistics company has this question after copying the example files from anthropics/cwc-long-running-agents into his project.

The repository's reviewer is the evaluator subagent, `agents/evaluator.md`, which grades a feature without having seen it built. A wrapper invokes it like this:

```bash
claude --agent evaluator -p "<review prompt>"
```

The evaluator answers `PASS` or `NEEDS_WORK` with specific findings. What the loop does with that verdict is up to him, since the wrapper is his own code. In the pattern the README describes, the findings from a `NEEDS_WORK` verdict become the starting prompt of the next builder session. The builder then reworks the feature and the evaluator reviews it again, which closes the build/evaluate/rebuild loop.